# Briefing for Counsel New to the Litigation Counsel Plugin

This briefing covers four conventions of the Litigation Counsel Plugin (litigation-legal), which Anthropic publishes in its claude-for-legal repository.

**Company context can be reused.** The plugin's practice profile is a `CLAUDE.md` file of house settings, and by convention it opens with a section headed `## Company profile`. Counsel who run other `-legal` plugins from the same repository can copy that section over instead of re-entering the same context.

**One file defines the portfolio.** The ledger `_log.yaml` is the source of truth for portfolio state, and the plugin's README advises keeping it clean. Closing a matter does not remove it from the ledger. Closed matters remain there as searchable history, while `/portfolio-status` filters them out of active rollups by default.

**Markers are tasks.** Drafts and skill outputs may contain `[CITE: ...]`, `[VERIFY: ...]` and `[SME VERIFY: ...]`. The README treats these three inline markers as action items and not as disclaimers. It states: "A draft or triage with unresolved markers is not final, regardless of how polished it reads."

**Judgment calls go to a qualified attorney.** The marker `[SME VERIFY: specific judgment call]` attaches to judgments that require review by a subject-matter expert (SME), defined as a licensed attorney qualified in the relevant jurisdiction or area. Merit reads, significance tags, objection strength and privilege status are the listed examples. The README says that the marker is used liberally and that anything judgment-heavy should carry it.